The Claude Developer Console received two API key updates on December 4, 2024. Its Usage and Cost pages gained the ability to group by API key. Its API keys page gained two new columns, **Last used at** and **Cost**, along with the ability to sort by any column.